A warehouse inventory system written in Java lets staff ask Claude about stock levels. Its build file lists two Anthropic dependencies, the core library and `anthropic-java-mcp`. The engineer planning a move to the October 2026 API revision asks whether to bump one now and the other next quarter.

Both should change at once. Version 3.0.0 of `com.anthropic:anthropic-java` is the first Java SDK release to use Claude API version `2026-10-21`. Six related artifacts have a 3.0.0 release that goes with it:

- `anthropic-java-bedrock`
- `anthropic-java-vertex`
- `anthropic-java-aws`
- `anthropic-java-foundry`
- `anthropic-java-google-cloud`
- `anthropic-java-mcp`

A project that uses any of these moves it to 3.0.0 in the same upgrade as the core artifact. The warehouse engineer therefore sets both `anthropic-java` and `anthropic-java-mcp` to 3.0.0, updates the code for the breaking changes and the new SDK version, and tests against `2026-10-21` before shipping.